A researcher who needs congressional bills, votes and members alongside the US Code and the Federal Register can query them through one service, which also holds SEC filings, federal spending, Census data and data from the Federal Reserve. Together these make up the United States portion of Twinkle Hub, an open data listing in the Claude marketplace on claude.com.